Managing sales outreach campaigns, leads, audiences and conversations directly from AI is the stated purpose of one extension in the Claude marketplace. That extension connects Claude to an outreach platform that works across multiple channels. The platform is La Growth Machine, also known by the initials LGM, and the marketplace lists the extension under the same name.